A marketing agency keeps one Claude workspace per client campaign. A single automated copywriting worker joins a workspace when a campaign starts and leaves when it ends, and the developer wants the campaign tool to handle those changes.

The worker's identity is a service account, the non-human identity that tokens from Workload Identity Federation (WIF) act as. Claude Platform's Admin API manages its explicit workspace memberships on this path:

```
/v1/organizations/service_accounts/{service_account_id}/workspaces
```

`GET` reads the memberships and `POST` adds one. `DELETE` removes one, and it targets the longer path `.../workspaces/{workspace_id}`, which names the workspace to leave. Explicit memberships are for workspaces other than the organization's default, where every service account is already an implicit member. The campaign tool sends the API version header and an OAuth bearer token with the `org:admin` scope on each request.